The non-promptable, company-held path of Enterprise Frontier Safeguards (EFS) for customer traffic (beta) is the only one that drops the per-customer eligibility check. It applies on Claude Platform when end users can't send open-ended prompts and get open-ended output, and when the company serving Claude holds the key and the safety data bucket itself. A single user profile, the API record that tells an application's requests apart from others, represents the whole application. On a cloud platform, including Claude Platform on AWS, the company has to ask its account team first.